**Judging an upload without seeing the file (Inference hooks file checks, beta)**

Sometimes an AI security server must allow or deny an upload without having the file's bytes. In Claude Enterprise's Inference hooks, this happens when the file frame for that upload has a `content` object of type `not_sent`. The verdict then rests on the remaining fields and on the server's own policy. Microsoft Purview label information is reported the same way whether or not the file is included, which makes a labels-only rule possible. The field that carries this information is `file.sensitivity_labels`, and it is always present.